A research engineer keeps a second terminal open to watch Claude's replies stream out of her local server, and the connection closes whenever things stay quiet for a while.

Her server is a two-way Claude Code channel: an MCP server that pushes events into a session and lets Claude answer through a reply tool. Channels are in research preview, and on Team and Enterprise plans the organization must explicitly enable them. Her replies travel over Server-Sent Events (SSE), a long-lived HTTP stream that may sit idle between messages.

The two-way TypeScript example handles this in the options it passes to Bun's HTTP listener:

```ts
Bun.serve({
  port: 8788,
  hostname: '127.0.0.1',
  idleTimeout: 0,  // don't close idle SSE streams
  async fetch(req) {
    // request handling
  },
})
```

Setting `idleTimeout: 0` keeps idle streams open. Binding to `127.0.0.1` shuts out other machines, although a web page in a local browser can still reach port 8788, so the handler also needs `Host` and `Origin` checks.